Authorization for a non-human identity in an Anthropic organization lives on the objects that reference that identity, namely federation rules, according to the documentation of the Anthropic Terraform provider. The identity being referenced is made of two things, a name and an organization, which is why the documentation calls it a pure identity. Its name in the provider is service account, and Terraform exposes it through the `anthropic_service_account` data source.